Priya runs platform operations for a logistics company. Her team keeps its Anthropic organization in Terraform, and she has a federation rule that she wants switched on for one particular workspace, recorded in code like everything else.

The Anthropic Terraform provider has a resource for this, `anthropic_federation_rule_workspace`, which enables a federation rule for a specific workspace. The provider installs from the Terraform Registry with `terraform init` when the configuration uses `source = "anthropics/anthropic"`, its only official source address. Priya then declares the pairing:

```terraform
resource "anthropic_federation_rule_workspace" "example_federation_rule_workspace" {
  federation_rule_id = anthropic_federation_rule.example_federation_rule.id
  workspace_id       = "wrkspc_01AbCdEfGhJkLmNpQrStUvWx"
}
```

She should keep in mind that the provider is in public beta. It is pre-release software, and breaking changes may require updates to her configuration as development continues.